**Q: New here. Our first plugin upload through the Claude Enterprise Plugins API succeeded and that build is being served. Should I announce it to staff, or is there another switch?**

Hold the announcement, because there is another switch. The served version only decides which build members get; the installation setting decides who can use the plugin at all.

A plugin created through the API inherits the default installation setting of its marketplace, and that default is `not_available` unless someone has set one. Check the plugin's `organization_installation_preference` and `organization_installation_preference_inherited` fields to see the organization-wide value and whether it comes from the marketplace. To open access for the whole organization or one group, call `POST /v1/organizations/plugins/{plugin_id}/installation_settings/{target}`.